**If someone uploads a huge file through the self-hosted Agent Proxy, does my request hook get all of it? And does the server get a cut-off copy?**

The hook may get only part, while the server's copy stays whole. The request hook, the executable named `request`, reads the body on standard input after an empty line, up to the limit in `SELF_HOSTED_AGENT_PROXY_HOOK_MAX_BODY_BYTES`. Anything longer is truncated for the hook only, and the self-hosted Agent Proxy still forwards the whole body. A rule that reads bodies should therefore block the request when `CLAUDE_AGENT_PROXY_BODY_TRUNCATED` is `1`.

A chunked body reaches the hook as one chunk. If the body arrives too slowly, the proxy answers 503 without running the hook.